`mid-conversation-tool-changes-2026-07-01`, the beta for by-reference tool changes, reaches further than `inline-tools-2026-09-15`, the beta for defining a tool inside a message. Both are documented for the Claude API, Claude Platform on AWS, Claude Models on Google Cloud (Anthropic managed) and Microsoft Foundry. Claude in Amazon Bedrock (`bedrock-mantle`) and Google Cloud Vertex AI have documentation for by-reference changes only, not for inline definitions.